The claim "Σ 1/n ≤ ζ(1)" fails because ζ(1) is a pole, and the analytic continuation of a sum is not the sum. To expose such errors, evaluate the bounding function at the boundary of the claimed range whenever a sum that looks divergent is called "bounded by ζ(s)" or something similar. Finding a pole or ∞ at that point shows the original sum diverges, whatever values the continued function takes elsewhere. In the verifier patterns of Anthropic's math-olympiad plugin this is Pattern 6, "Divergent sum behind analytic continuation".